tiktok-pixel-events-check belongs to TikTok Ads Skills by PaidSync.ai, a plugin in the Claude marketplace. According to its listing, the skill checks whether TikTok is told about the sales and leads that an account optimises for. Its checks include each key event received by the TikTok Pixel and the Events API, deduplication by event ID, and the click ID.